**I don't have a Patlytics account, but I figured adding the plugin in Claude would be enough to start searching. Can one login cover our whole team?**

Adding it isn't enough. Access to the Patlytics connector is for existing Patlytics users, so you need a Patlytics account first. A shared team login isn't how it works either: each member signs in with their own account through OAuth, the sign-in method the connector uses. Results are then scoped to that member's organization, which determines, for example, whose saved patents the connector can list.